**What can I put in `thinking.type` on a Claude Messages API call?**

*I'm writing validation for our request builder. What's the full list?*

There are four values for `type` inside the `thinking` field of a `messages/create` request:

- `"adaptive"` lets Claude judge whether to think and for how long.
- `"disabled"` means no thinking at all.
- `"between_tools"` skips up-front thinking, while progress updates still come back with text.
- `"enabled"` is extended thinking, a deprecated mode that works against a token budget.

Your validator should not assume that every model takes all four. Claude Opus 5.6, for example, answers `"disabled"` and `"enabled"` with a 400 error, and `"between_tools"` works only on Claude Sonnet 5.5.